ZoomVideoSDK.Win32, the native C++ sample reviewed in the Zoom plugin's UI Integration Guide for Zoom Video SDK Windows, passed several checks in the guide's production review. It implemented all 80+ delegate callbacks in ZoomSDKManager.cpp, checked SDK pointers for null consistently, and wrapped all SDK calls in try/catch blocks. Device enumeration used the proper SDK interfaces. The review also approved its Canvas API usage through `startVideoCanvasPreview` and `subscribeWithView`, and found `WideCharToMultiByte` used correctly for UTF-8 string conversion.